**Q: I'm putting together a cost estimate and figured the endpoint I pick on Bedrock or Google Cloud only changes routing. Does it change the price of Claude too?**

It does for Claude 4.5 models and beyond, meaning from Claude Sonnet 4.5, Haiku 4.5 and Opus 4.5 onward. On Amazon Bedrock and Claude Models on Google Cloud (Google managed), regional and multi-region endpoints are priced 10 percent above global endpoints. Usage that would cost $100 on a global endpoint comes to $110 on one of them.

On Bedrock the premium applies to regional endpoints, which guarantee routing through specific regions. On the Google-managed platform it also covers multi-region endpoints, which route dynamically within a geographic area. Anthropic's first-party Claude API is global by default and has its own data residency options and pricing.